A clear name, a good description and searchable keywords are what make a Claude Code slash command discoverable in a marketplace, according to the plugin-dev plugin's command-development skill. Polished presentation and consistent branding are what make it professional. These two principles, Discoverable and Professional, are the first and second items under Marketplace Success in the skill's reference file `marketplace-considerations.md`.